The `--check-integrations` flag belongs to the `cold-start-interview` skill in Anthropic's ip-legal plugin:

```
/ip-legal:cold-start-interview --check-integrations
```

It re-runs the availability check for five integrations: the IP management system, patent research, legal research, document storage and Slack. The results update the `## Available integrations` section of the practice profile at `~/.claude/plugins/config/claude-for-legal/ip-legal/CLAUDE.md`. No interview takes place. The flag is meant for use after an MCP is connected or disconnected.